An agent whose job is to build other agents came out of Cresta's customer experience (CX) expertise. The company used the Claude Agent SDK as the foundation, and its team runs an evaluation of the agent with every new Claude model. Cresta named this agent builder Conductor.